A newly appointed organization administrator at a federal agency notices that an AI platform setting differs from what he remembers. He wants a record of administrative changes that he can check, and he is curious what checks apply to the vendor's own staff.

Claude for Government, Anthropic's platform for federal and state agencies, has oversight measures on both sides. Administrative actions are recorded in an audit log that organization administrators can review, so that log is where he looks. On Anthropic's side, sensitive operations require two-person approval. Anthropic groups these controls under the phrase "Oversight by design," together with usage exports that contain metering data only.